Unblocked, the Claude marketplace plugin that calls itself the context layer for agentic software development, connects to a range of workplace and engineering tools. Its listing names eleven of them: GitHub, GitLab, Slack, Microsoft Teams, Jira, Linear, Confluence, Notion, Google Drive, Sentry and Datadog. The list ends with "and more," so these eleven are not presented as the complete set.